Someone who attaches a file to a Claude conversation and later shares that conversation openly may wonder whether the file goes along. It doesn't. People who open the shared page get the chat as of the time of sharing, and attached files are not part of it. This exclusion applies to the snapshot behind a public link, the sharing option for Claude's Free, Pro, Max, and Ultra plans.